Is the Chronograph MCP server for Claude limited to pulling performance numbers?

No, performance metrics are one of five capabilities that Chronograph's listing in the Claude marketplace describes. The Chronograph MCP server, which is the connector that lets users work with their Chronograph data directly in Claude, allows users to do the following:

- query portfolio data
- analyze investments
- search for entities
- retrieve performance metrics
- access Chronograph's help documentation

The first four deal with a user's investment data, while the last one covers Chronograph's own help material. All of this sits in a connector designed for private investment workflows.